**We run a separate deployment per customer. With Linked billing on Claude Platform, can a credential be restricted to just one of them?**

Yes. Linked billing, the part of the Claude Platform OAuth beta in which customers link their organizations to your app so that usage can be billed to them, supports a separate credential for each customer. Such a credential is limited to one customer.

The option is meant for single-tenant products, where each customer has their own instance of your product, and for sandboxes. Your setup of one deployment per customer fits the single-tenant case: each deployment can hold a credential limited to the customer it serves. Claude Platform OAuth is prerelease software, so endpoints, parameters, and behavior can change during the beta.